`tokenVersion`, found under `tunnel` in the MCP tunnel Helm chart's `values.yaml`, controls rotation of the tunnel token for a Claude Platform MCP tunnel (research preview) installed with programmatic access. It is written as a quoted number:

```yaml
tunnel:
  tokenVersion: "1"
```

Incrementing the value schedules a rotation, and the tunnel token is rotated on the next upgrade of the Helm release.